# How to page through all results from `GET /v1/tunnels`

These steps retrieve a complete list from List Tunnels, an endpoint of the Claude API's Tunnels API. The API is in research preview and may change without a deprecation period.

**1. Make the first request.** Send the API key as a Bearer token in the `Authorization` header, along with the version header and the required beta header:

```bash
curl https://api.anthropic.com/v1/tunnels \
    -H 'anthropic-version: 2026-10-21' \
    -H 'anthropic-beta: mcp-tunnels-2026-06-22' \
    -H "Authorization: Bearer $ANTHROPIC_API_KEY"
```

**2. Pick a page size.** With no `limit` query parameter, a page holds at most 20 tunnels. Raise `limit` to cut down the number of requests; the highest allowed value is 1000.

**3. Read both response fields.** Collect the `BetaTunnel` objects from the `data` array, then look at `next_page`. A string there is the cursor for the next page, and null means that no more results exist.

**4. Send the cursor back.** Put the `next_page` string into the `page` query parameter of the following call. The cursor is opaque, so pass it along exactly as received and do not parse it or build one by hand. Here the shell variable `NEXT_PAGE` holds the value from the previous response:

```bash
curl -G https://api.anthropic.com/v1/tunnels \
    --data-urlencode "limit=1000" \
    --data-urlencode "page=$NEXT_PAGE" \
    -H 'anthropic-version: 2026-10-21' \
    -H 'anthropic-beta: mcp-tunnels-2026-06-22' \
    -H "Authorization: Bearer $ANTHROPIC_API_KEY"
```

**5. Repeat steps 3 and 4** until `next_page` comes back as null.